# Label, taint and RuntimeClass: placing `runc` sandboxes in self-hosted Claude Managed Agents

When the Kubernetes nodes of a self-hosted Claude Managed Agents install can run neither gVisor nor Kata, sandboxes can run under `runc`, the standard container runtime. Agents' commands then share the node's kernel, and a kernel flaw can give an agent control of the node and every pod on it. Such a setup requires nodes that carry sandboxes alone, on a cluster outside Google Kubernetes Engine (GKE).

Placement has two halves. The first belongs to the nodes. Every sandbox node receives the label `cma.anthropic.com/sandbox-node=true` and the taint `cma.anthropic.com/sandbox-node=true:NoSchedule`. The taint keeps other pods off the node.

The second half is a RuntimeClass, the Kubernetes object that chooses both the runtime and the nodes for sandbox pods. It is saved as `runc.yaml` and applied with `kubectl apply -f runc.yaml`:

```yaml
apiVersion: node.k8s.io/v1
kind: RuntimeClass
metadata:
  name: runc
handler: runc
scheduling:
  nodeSelector:
    cma.anthropic.com/sandbox-node: "true"
  tolerations:
    - key: cma.anthropic.com/sandbox-node
      operator: Equal
      value: "true"
      effect: NoSchedule
```

In this definition, `handler` names the runtime, while `scheduling` handles the nodes. The `nodeSelector` repeats the node label, and the toleration repeats the key, value and effect of the taint. The `scheduling` block has to stay in the file: with it removed, sandboxes can run beside your other workloads.

Reserving the nodes and creating the RuntimeClass are the first two of four setup steps. The third names the class in the sandbox values file, `cma-values.yaml`, and the fourth installs or updates the sandbox chart.